**Annotated request: asking Anthropic to turn on MCP tunnels for claude.ai**

> Subject: MCP tunnel access for our Claude Enterprise organization
>
> We run a Model Context Protocol (MCP) server on our private network and want our members to use it from claude.ai. Please enable MCP tunnels for us. Our organization ID is pasted below. We took part in the claude.ai research preview and plan to upgrade that tunnel.

**Why a message is needed.** Anthropic enables MCP tunnels for each organization separately, and nobody inside the organization has a switch for them in claude.ai. Asking the Anthropic account team is the only route.

**What is being asked for.** With a tunnel, the private server is added to claude.ai as a custom connector. Requests from Claude reach it through the tunnel stack, software that the organization runs inside its own network.

**Where the ID comes from.** Copy it from **Organization settings > Organization and access** at `https://claude.ai/admin-settings/organization`.

**What to confirm before sending.** The organization must be on the Claude Enterprise plan. Certain compliance configurations, the HIPAA configuration among them, rule tunnels out.

**Why a preview participant still writes.** Normally **Tunnels** shows up in **Organization settings** for an Owner (a member with the Owner or Primary Owner role) once access is granted. Research preview organizations have had that page all along, so its presence proves nothing for them, and they must request access before they upgrade. To tell whether an existing tunnel dates from the preview, open its page and look for a **Beta** badge, the words **Beta token**, or a missing **Connect tokens** section. Any one of these marks a research preview tunnel.